# Who governs access to exported Claude prompts and responses

Who can read the prompts and responses in your Claude API traces, and how long they are kept, depends on the observability platform that receives them: the platform applies its own access and retention settings to what it stores. Compare those settings with what your organization requires. The check matters for the OpenTelemetry content mode that adds prompt and response text to spans, which is Full content, or `content` in the Anthropic SDK.